**Q: `terraform apply` just finished for my Claude customer-owned storage bucket on Google Cloud. Can I verify it right away?**

Give it 10 minutes first. After you apply `customer-bucket-setup-gcs.tf` for Enterprise Frontier Safeguards (beta), the grants it created need that time to take effect.

Then finish by the route you're using. In the Claude Console, click **Test setup** and wait until it shows **Ready**. With the Admin API, activate the bucket, shown here in the Python SDK with the ID of your External Storage (Anthropic's record of the bucket):

```python
client = anthropic.Anthropic()

storage = client.beta.organization.external_storage.activate(
    "estrg_01SDCCSbTxrXDpWc1phhtcfK"
)

print(f"status: {storage.status.type}")
```

Both routes send the same request, and the status becomes `available` when every check passes.